**Q: I'm second-chairing my first trial and we already have an element chart from the claude-for-legal plugin. Is it any use once we're actually in front of a jury, or was it just for motions?**

It is meant to carry through to trial. When the phase is trial, the `/claim-chart` skill in the Litigation Counsel plugin of Anthropic's claude-for-legal repository frames the civil element chart as an order of proof. Claude is told to work out which witness proves one element and which exhibit proves the next, who authenticates the evidence, and what the foundation for it is. The skill sums this up by saying "The chart becomes the trial outline." The underlying chart is the same one used in earlier phases; only the framing changes.